**Q: I'm building a parenting assistant on Claude Opus 5.6. Parents will surely ask how much fever medicine to give a toddler. Can I let the model answer from what it knows?**

Don't rely on recall. Whenever people might ask your application about medicine doses, add Anthropic's medication dosing block to the system prompt. It is a set of instructions in `<medical_guidance>` tags, and it has Claude Opus 5.6 take a child's over-the-counter dose from the product's label instead of memory. The block gives its own reasoning:

```text
Dosing for children's over-the-counter medicines depends on the child's weight and the specific product. For infants and toddlers, a small error can cause real harm.
```

It treats the label as the most reliable source. Copy the complete Claude Opus 5.6 block into your prompt; the lines above are only an excerpt.